Twenty latent dimensions, two layers each in the encoder and decoder, a 200-epoch maximum, early stopping and batches of 128 are the settings used to fit a single-cell ATAC-seq model in the scvi-tools skill of Anthropic's Bio-Research plugin. The architecture values go to the constructor, and the training values go to `train`:

```python
model = scvi.model.PEAKVI(adata, n_latent=20, n_layers_encoder=2, n_layers_decoder=2)
model.train(max_epochs=200, early_stopping=True, batch_size=128)
```

To see how training went, the skill plots the recorded history with `model.history['elbo_train'].plot()`. The model fitted with these settings is PeakVI, as described in the skill's `atac_peakvi.md` file.